**Q: Which code-injection env vars does sec-default block plugins from touching?**

Ten of them. Claude Code's sec-default mod refuses a person's plugin (one the user installed) setting or unsetting these variables, because they can load code into a child process the engine starts, and a managed hook's command is one such child. They fall into three groups:

- The loader's variables: `LD_PRELOAD`, `LD_LIBRARY_PATH`, `LD_AUDIT`, `DYLD_INSERT_LIBRARIES`, `DYLD_LIBRARY_PATH` and `DYLD_FRAMEWORK_PATH`.
- A shell's start file: `BASH_ENV`, `ENV` and `ZDOTDIR`.
- The runtime's options: `NODE_OPTIONS`.

The refusal applies to writes and unsets made through `$.env.set`, the call that changes the session's own environment.